**What a kept change leaves behind**

The as-tool run of the support-desk example in Anthropic's single-agent-loop-kit repository shows that a refactoring can be kept with work still open. On 2026-10-09 the person directing it kept a change that calls the `diagnostics` subagent as a tool, and the run's plan then wrote down three kinds of remaining work.

The first kind is structural. Calling `diagnostics` as a tool does not remove it: it still has a separate prompt, a separate owner and separate evals. What it returns is still a summary, and the plan notes that summaries lose detail. Each call also runs a nested model loop, which adds latency, and that loop still reads the full 900-line device log. The plan marks these limits for a later look, giving the next model upgrade as an example of when.

The second kind is missing measurement. Two diagnostics tasks had been proposed, one where the serial number arrives on a second turn and one where the serial number does not exist. It was agreed to leave them out of the eval, and they were still absent when the change was kept.

The third kind is questions put to owners. Two lines of the router prompt, `router.md:17` and `router.md:18`, contradict each other, and someone must choose the intended behaviour. A prompt line, `returns.md:15`, is the only guard against an ineligible return, and the plan asks whether `create_return` should refuse such orders itself. It also asks whether `get_account` and `update_shipping_address` can return a masked address, who owns the router prompt, and whether two days of traces represent typical traffic.